**Q: Before I wire this into my config, what do I actually get back about each person when Terraform lists my Anthropic organization's users? I'm hoping there's a join date in there.**

There is one. The `anthropic_organization_users` data source in the Anthropic Terraform provider (public beta) returns a list named `items`, and each entry has five read-only attributes, all of type String:

- `added_at` is an RFC 3339 datetime string indicating when the user joined the organization.
- `email` is the email of the user.
- `id` is the ID of the user.
- `name` is the name of the user.
- `role` is the user's organization role.

The join date you want is `added_at`. Like the other four attributes, it arrives as a string.